The Wrong-Path Detector (SDK vs REST) is step 9 of the Meeting SDK 5-Minute Preflight Runbook in the partner-built Zoom plugin of Anthropic's knowledge-work-plugins repository. It says an implementation that produces `join_url` links instead of SDK join calls is on the REST path. It also says code that depends on `GET/POST /v2/meetings` is on the wrong path when the user asked for an embedded, in-app join experience.